To save time, Marek wrote a shortcut into his accounting connector's authorization server: it trusts a signed token whenever the issuer's hostname matches one on file. That shortcut fails the pre-launch checks for Enterprise Managed Auth, the Claude Team and Enterprise feature that connects an organization's users to a connector without OAuth consent screens.

Claude sends an identity assertion, a signed JWT whose `iss` claim names its issuer. The server must refuse any `iss` that no customer workspace has registered, including one that differs from a registered issuer only in its path. A Claude issuer URL carries its ID in the path:

```
https://identity.anthropic.com/issuers/<issuer-id>
```

Marek therefore matches the whole URL. He also tests that an issuer stops working once a workspace removes it or replaces it with another.